Status 401, status 403, status 404, and "Redirect (status 3xx)" are Claude OpenTelemetry delivery errors that likely trace back to how the destination (your registered OTLP endpoint) is configured. A 401 or 403 suggests a wrong authentication header. A 404 suggests a wrong path in the **OTLP endpoint URL** or the **Traces endpoint URL**. A redirect means the endpoint pointed the request elsewhere; the Claude API doesn't follow redirects, so enter the URL it redirects to. A `3xx` response also makes the API disable the destination.